**How many tools does the MSCI Connector for Claude have?**

The MSCI Connector's listing in the Claude marketplace shows 24 tools. One of them, `calculate_metrics`, stands outside the naming groups. The other 23 fall into groups by a short label in the tool name:

- Nine contain `index`, such as `get_index_dashboard`.
- One contains `pa`: `get_pa_help`.
- Three contain `pci`, such as `get_pci_measure_detail`.
- Three contain `tpm`, such as `get_tpm_context`.
- Four contain `rai`, such as `get_rai_catalog`.
- Three contain `at`, such as `get_at_server_info`.

MSCI says the connector provides entitlement-based access to its proprietary data and analytics.